When the upstream service fails, or a lookup matches nobody, an operations engineer wants his tool to reply with an explanation. The sample handler in the Node/TypeScript guide of Anthropic's mcp-builder skill (anthropics/skills repository, v1 of `@modelcontextprotocol/sdk`) covers both cases with text content. Its logic sits inside try/catch, and the catch block returns the result of the helper `handleApiError` instead of throwing:

```typescript
} catch (error) {
  return {
    content: [{
      type: "text",
      text: handleApiError(error)
    }]
  };
}
```

An empty search is handled earlier, inside the try block, with a plain message that includes the query:

```typescript
if (!users.length) {
  return {
    content: [{
      type: "text",
      text: `No users found matching '${params.query}'`
    }]
  };
}
```

In both cases the return value has the same `content` shape that carries the text of a successful search.